The status **Test link only** covers two situations in sign-up from your connector, a Signing in with Claude beta feature. Its basic meaning in the Claude Console's **Sign-up with Claude** column is that the **Continue with Claude** dialog box appears only on the connector's claude.ai test page. It is also what an approved connector shows until Anthropic turns the dialog box on. For that reason the status alone can't tell you whether approval happened. Don't submit an approved connector again, and ask Anthropic support if you need to know whether yours was approved.